**Claude Tag and its relationship to Claude Platform**

Claude Tag is a product of claude.ai. It has no connection to the Claude Console, nor to Claude Platform organizations, workspaces or API usage. One consequence shows up in the Claude Tag API (beta, Claude Enterprise organizations only): since nothing in Claude Tag belongs to a Claude Platform workspace, the API ignores the `anthropic-workspace-id` header when a request includes it.